**Is there a way to ask Claude questions about our Insider One data in plain English?**

Yes. Insider One is listed as a plugin in the Claude marketplace, and its stated purpose is to let you query the Insider One CDP and APIs using natural language. You phrase the request as an ordinary question. The listing has an "Add to Claude" link, which opens in a new tab. It describes the underlying component as Insider MCP, which the listing says gives AI-powered clients controlled, read-only access to Insider CDP and APIs.